**Project instructions that already exist in the repository**

Jun joins an open-source project whose maintainers keep their rules for coding assistants in a file named `AGENTS.md`. He has been pasting its contents into each new session so that Claude follows them.

In the Code tab of Claude Desktop, that step became unnecessary with v2.2553.13 (2026-09-21), which added `AGENTS.md` support. In a folder with no `CLAUDE.md`, Claude reads `AGENTS.md` for project instructions. Jun opens the project folder in a Code session and leaves the file where it is.

Two conditions apply. The behavior covers folders that have no `CLAUDE.md`, so Jun should check whether the repository contains one. Also, at that release the support was not yet available in third-party deployments of Claude Desktop.